**Q: I figure `--transform-error error.message` leaves the `ant` CLI printing a single line with only the message. Right?**

Not quite. The flag trims the response body down to its `error.message` field, but the line with the method, URL, and status is still printed first. Here is a request for a Claude Managed Agents agent that doesn't exist:

```bash
ant beta:agents retrieve --agent-id agent_011CZZVDfwpymJkThABEftc3 \
  --transform-error error.message --raw-output
```

```text
GET "https://api.anthropic.com/v1/agents/agent_011CZZVDfwpymJkThABEftc3": 404 Not Found
Agent not found.
```

The message appears without quotes because of `--raw-output`. Both lines go to stderr, and the command exits with code 1.